**Q: I'm confused. MCP says it encourages AI tools, but it also bans AI-generated comments and Discord messages. Isn't that contradictory?**

The two positions cover different activities. The Model Context Protocol (MCP) AI Contribution Policy welcomes disclosed AI help with work such as code generation and bug fixes. Its prohibitions are about taking part in conversations. The project holds that everyone benefits from engaging with and learning from humans where it matters most, so it does not want AI used in direct human-to-human communication. The prohibited items are AI-generated Discord messages, AI-generated comments and replies, overly verbose unedited AI-generated issues, and AI-generated multimedia. These stay prohibited even when the AI use is disclosed.